Step 2 in the Token and Scope Troubleshooting guide of the Zoom plugin, a partner-built Claude plugin in Anthropic's knowledge-work-plugins repository, is to confirm the exact endpoint and operation, since token scope errors are endpoint-specific. The guide says to capture three things: the HTTP method and path, the full error response body from Zoom, and the token's `scope` string if it is present in the token response. Its example of a method and path is:

```
GET /v2/users/me/token?type=zak
```